# Troubleshooting control of the cloud browser in Claude

These entries apply to the cloud browser, the browser that runs on Anthropic's servers and that you can take over from Claude. It is in beta, rolling out gradually on Pro, Max, and Ultra plans on web, desktop, and mobile, and it isn't offered on Free, Team, or Enterprise plans.

## "Take control" is missing

**Cause:** The option appears only while the cloud browser has a page open.

**Fix:** If the browser has stopped, ask Claude to open the page again.

## Claude has the browser again, but I never handed it back

**Cause:** Control returns to Claude by itself in two cases: after a time limit, and when you close the browser's panel.

**Prevention:** If you don't want Claude to stay signed in to a site, sign out first, before you close the panel and before the time limit hands control back.

## Control went back while I was still signed in

**Why it matters:** Claude stays signed in to that site in that chat or task and can act as you.

**Fix:** If you don't want that, select "Take control" again and sign out. Sign out of the site and also of any account you used to get in, such as Google or Apple.

## Claude isn't using the browser

**Cause:** You may still be in control. Claude can't use the cloud browser while you hold it, although it can see what you enter and any pages still open at hand-back.

**Fix:** Select "Hand back to Claude" on web and desktop, or "Hand back" on iPhone and Android.